**Timeline: one working day around a vault archive call in Claude Managed Agents**

A vault in Claude Managed Agents (beta) is the collection of third-party credentials that belongs to one end user. This timeline follows Alice's vault, which holds a Slack credential and a second MCP credential.

*09:00.* The app starts a session with the Python SDK and attaches the vault:

```python
session = client.beta.sessions.create(
    agent=agent.id,
    environment_id=environment.id,
    vault_ids=[vault.id],
    title="Alice's Slack digest",
)
```

*09:20.* An operator calls `POST /v1/vaults/{id}/archive` for that vault. The operation cascades, so both credentials are archived along with their parent. Their secrets are purged, while the records stay for auditing.

*09:21.* The 09:00 session has not stopped, because running sessions continue after their vault is archived. It should not be expected to keep authenticating indefinitely, though. Credentials are re-resolved periodically, and archival takes effect in running sessions without a restart.

*11:00.* A scheduled job starts a second session with the same ID in `vault_ids`. This one fails, as does any future session that references an archived vault.

*11:10.* The on-call developer lists vaults and cannot see Alice's. Archived records are left out of list results by default. Repeating the request with `include_archived=true` brings the vault back into view.

*17:00.* The transcript of the morning session still exists. Sessions are stateful resources, and a transcript persists until the developer deletes it. Purging the vault's secrets and removing the transcript are two separate actions.